In Claude Enterprise audit logs, the metadata on an affected entity depends on what it is. A user account (`account`) carries `email_address`, and an invite to join a team or organization (`invite`) carries its `role`. A project (`chat_project`) shows visibility in `is_private`. A knowledge base document (`chat_project_document`) has `project_uuid`, as does a conversation (`chat_conversation`) when it belongs to a project. An SSO connection (`sso_connection`) reports `connection_type`, `state` and `domains`, while an uploaded `file` has no metadata. These seven kinds are the `AuditEntityType` values.